The organizer of a coding bootcamp wants the Browser pane in the Claude desktop app to show only students' local project previews. She already turned off Claude's tools on outside pages, yet students can still open any site in the pane.

She used `browserExternalPageTools`, which only keeps Claude's tools off external pages and lets people browse. To block external sites for people and Claude alike, she sets `disableBrowserExternalNavigation` instead, in `managed-settings.json`:

```json
{
  "disableBrowserExternalNavigation": true
}
```

Only the JSON Boolean `true` takes effect. Localhost dev server previews in the Code tab keep working, while in the desktop app's Cowork and chat the built-in browser is off for people and Claude. Both keys are managed settings that the desktop app reads and the terminal CLI ignores.